Priya leads a small security firm, and she has heard that some organizations get access from Anthropic that her team does not see in its own account. She has been asking colleagues at other companies where they signed up.

The place to start is Anthropic's Verification Portal. Anthropic offers several verification programs, the Cyber Verification Program among them, and it also offers access to models that might not be generally available. An organization gets into one of these programs by applying. Priya opens the Verification Portal, looks at which programs are available to her organization, and applies for the one she wants. If the application is approved, Anthropic issues a "program" to her organization, which is then enabled for her team in the Claude Console.